Qing-Yu maintains an internal coding assistant built on the Claude Agent SDK. Her teammates keep asking for a left-hand panel of past conversations, where they can reopen Tuesday's chat, give it a better name, or branch off from it to try another approach. She has started writing code that picks apart the saved transcript files by hand.

She can stop writing that parser. The Claude Cookbook at platform.claude.com/cookbook has a recipe called "Building a session browser", published in March 2026. It shows how to list, read, rename, tag, and fork Claude Agent SDK sessions stored on disk, and it uses those operations to build a conversation history sidebar without a transcript parser. Her requests line up with them: listing fills the panel, reading reopens a chat, renaming and tagging organize it, and forking makes the branch.